For test material, Anthropic's On-Call Kit (the GitHub repository anthropics/oncall-kit) includes an invented incident thread that covers a whole incident, from the alert firing through investigation, root cause and fix to resolution. In the story, a bot announces an alert, an engineer finds that a rollback failed because the schema had already migrated, fixes forward, and closes the incident once metrics return to baseline. The thread is labeled "FICTIONAL — test fixture", so its people, dates and details are not real events. It is stored at `test-fixtures/corpus/threads/INC-2040.md`.